**What does "Claude Code can't read the keyboard here" mean? My keyboard works fine.**

The message is about standard input (stdin), not your hardware. Running `claude` without `-p` starts an interactive session, and an interactive session needs a terminal to read your keystrokes from. In your case stdin isn't a terminal: something piped it, something redirected it, or the program that launched `claude` supplied its own input stream.

Windows shows the message and exits in that situation. On macOS and Linux, it appears only if `/dev/tty` can't be opened.

To work interactively, start `claude` directly in a terminal with no piping or input redirection. To get a printed reply instead, add `-p`, as in `claude -p "your question"`.